Amara teaches an evening data course and wants her students to follow an example that turns English questions into database queries. Several of them open a fresh notebook and find that the imports fail because nothing is installed yet.

The example is the Claude Cookbook guide "Text to SQL with Claude" (published September 23, 2024), which runs in a Python notebook. Its setup installs five packages with one command in a cell:

```python
%pip install -q anthropic pandas voyageai matplotlib seaborn
```

The `anthropic` package supplies the client used to call Claude, and `pandas`, `voyageai`, `matplotlib` and `seaborn` complete the list. Amara should pass on one warning: the kernel may need a restart before the updated packages can be used. A student who still has trouble right after installing should restart the kernel and rerun the imports.